A volunteer reviewer is looking over a pull request to a Claude plugin for Zoom integrations. The author broadened what a skill does, renamed its main file to something more descriptive, and left the header block at the top untouched. The reviewer wants grounds for his comments.

The pre-merge maintenance checklist in the Zoom plugin's CONTRIBUTING.md, in anthropics/knowledge-work-plugins, supplies them. It says to confirm that the correct skill or product folder is being edited. It says to keep `SKILL.md` as the entrypoint in every skill directory, so the rename has to be reversed. It also says to verify that frontmatter, the metadata block at the top of the file, stays accurate: `name`, `description`, and any optional fields such as `triggers`, `argument-hint` or `user-invocable`. Because the skill's scope changed, he asks the author to recheck the description and any optional fields against the new behavior.